Leila Tanaka hands research chores to subagents, helper agents that Claude Code starts to do part of a task and report back. Working in auto mode, she noticed that a helper sometimes kept going after it had already delivered its findings, spending turns whose output nobody would read.

Claude Code 2.1.285 improved this behavior for subagents in auto mode. A subagent's run now ends as soon as it hands its report back to its caller. It no longer takes extra turns that reach no one.

Leila does not need to change anything beyond updating to 2.1.285. Once the report arrives at the agent that asked for it, the subagent's run is over.